# Glossary: four terms in Claude Enterprise member management

**Organization type.** An organization is either Claude Console (Claude Platform) or Claude Enterprise (claude.ai). Both use a single Admin API, and both reach members and invites through the same `/v1/organizations/` endpoints. The endpoints for groups and custom roles belong to that API too, but only Claude Enterprise organizations can call them.

**Pending invite.** An invite has the status `pending` while it waits to be accepted. Its cost depends on the Claude Enterprise plan. On a plan with a finite seat pool, the `pending` invite holds one seat until it is withdrawn or expires, and either event frees the seat. On a plan with no seat pool, an invite consumes nothing.

**Automatic provisioning.** This is the arrangement in which the organization's identity provider, the system behind single sign-on, provisions Claude Enterprise users automatically. It has two forms, JIT and SCIM. Under either one, an Admin API request to create an invite returns 400.

**SCIM group.** A Claude Enterprise group that the identity provider provisioned is marked like this:

```
source_type: "scim"
```

The identity provider owns the name and the membership of such a group. The Admin API can change neither, so a rename, an added member, or a removed member has to be made in the identity provider.

Two of these terms point to checks worth making before a write. Confirm whether the identity provider provisions users before sending invites, and read a group's `source_type` before trying to edit it.